Three signs suggest that a request to Claude could be restructured: it asks Claude to weigh multiple options, it calls for several types of analysis, or it covers different aspects of one problem at the same time. If such a task separates into sub-problems that are independent of each other, it is a good fit for a parallelization workflow, which runs the pieces side by side and then aggregates what they return.